**How an idea passes from originator to product owner**

Claude can misunderstand parts of an idea while drafting, so the person who raised it fixes those mistakes before the file goes into the shared location. The commit that follows adds who wrote it and when, and it places the idea where the product owner takes it up. In Anthropic's AI-native SDLC playbook, this handover is the commit of the `intent.md` proto-spec to the shared, version-controlled intent home.